A gateway operator who wants Claude Code sessions to receive auto mode's server-side checks needs to leave two request parts untouched, because they work together and one isn't enough. The first is the `safeguards` field in the request body. The second depends on the format: normally it is the `anthropic-beta` header, while on the Amazon Bedrock InvokeModel format it is a body field named `anthropic_beta`.